**Q: When role prompting Claude, how would a worked example distribute the pieces between system and user messages?**

Anthropic's AcmeBot example, an enterprise chatbot, splits the prompt in two.

The system prompt carries three things:
- the persona: AcmeBot, the enterprise-grade AI assistant for AcmeTechCo
- its duties: analyzing technical documents and providing actionable insights for engineering, product and ops teams
- its tone: professional and concise

The user turn carries another three:
- the end user's query, wrapped in `<user_query>` tags
- the rules for interaction, such as "If unsure, ask for clarification before proceeding"
- guidelines for specific situations, each with a sample reply

In that layout the system prompt describes who Claude is playing, while the rules and situational guidelines sit in the same turn as the question being answered.